To log a text reply from Claude in Amazon Bedrock (`bedrock-mantle`) in TypeScript, await a Messages API request and find the content block whose type is `text`. The request below goes to `anthropic.claude-opus-5-5` in `us-east-1`. It is sent by the client class from `@anthropic-ai/bedrock-sdk`, which is named `AnthropicBedrockMantle`.

```typescript
import { AnthropicBedrockMantle } from "@anthropic-ai/bedrock-sdk";

const client = new AnthropicBedrockMantle({ awsRegion: "us-east-1" });
const message = await client.messages.create({
  model: "anthropic.claude-opus-5-5",
  max_tokens: 1024,
  messages: [{ role: "user", content: "Explain recursion briefly." }]
});

const textBlock = message.content.find((block) => block.type === "text");
if (textBlock) {
  console.log(textBlock.text);
}
```